**A plugin repository is missing from the GitHub list**

While adding an organization plugin marketplace from github.com on claude.ai, you might search for a repository, or enter it in `owner/repo` form, and not find it among the private and internal repositories listed. The fix is to grant repository access on GitHub and then return to the **Sync from GitHub** dialog. An empty list shows an install button for this purpose. A list with other repositories in it has a link at the bottom labeled **Install the Claude GitHub App**.